**Connectors in Claude Code cloud scheduled tasks**

Connectors are the claude.ai integrations on your account, and they use MCP (Model Context Protocol). A Claude Code cloud scheduled task, formerly a routine and in research preview, can use your connected MCP connectors during each run to read from external services and write to them. A task that triages support requests, for example, might read from a Slack channel and create issues in Linear.